The `owner` attribute of the `anthropic_beta_plugin_marketplace` data source, part of the Anthropic Terraform provider, identifies the organization, or the member whose personal plugin marketplace it is. It has two read-only nested attributes. `owner.organization` covers a marketplace the organization owns, and its schema lists no fields. `owner.user` covers one member's personal marketplace and contains `user_id`, a string with the member's User ID.

```hcl
data "anthropic_beta_plugin_marketplace" "example" {
  marketplace_id = "marketplace_..."
}

output "marketplace_owner" {
  value = data.anthropic_beta_plugin_marketplace.example.owner
}
```